**`tracer.start_as_current_span` around a Claude stream**

`tracer.start_as_current_span("stream_haiku")`, called on your OpenTelemetry tracer, creates a parent span that can hold both a streamed Claude request and the work done on each chunk. The wrapper is needed because the Claude Python SDK's request span is not the current span while your loop body runs. Spans started in the read loop become siblings of the SDK span, never its children. SDK tracing is in beta.

```python
with tracer.start_as_current_span("stream_haiku"):
    with client.messages.stream(
        model="claude-sonnet-5-5",
        max_tokens=2000,
        messages=[{"role": "user", "content": "Write a haiku about distributed tracing."}],
    ) as stream:
        for text in stream.text_stream:
            print(text, end="", flush=True)
```